Identify the app, say where the callback goes, name the scopes, attach the per-click values and authenticate: a Python back end does all of this in one dictionary when it pushes authorization values in the Sign in with Claude beta.

```python
body = {
    "response_type": "code",
    "client_id": CLIENT_ID,
    "redirect_uri": REDIRECT_URI,
    "scope": "openid email",
    "state": state,
    "nonce": nonce,
    "code_challenge": code_challenge,
    "code_challenge_method": "S256",
    "client_assertion_type": JWT_BEARER,
    "client_assertion": client_assertion(),
}
```

Here `client_assertion()` returns a short-lived JWT that your identity provider issues, and `JWT_BEARER` holds its type. Public clients send eight fields, without the two whose names begin with `client_assertion`. Posted as JSON to `https://auth.claude.com/v1/oauth/par`, the dictionary forms the pushed authorization request (PAR).